Claude Code's system prompt for more advanced models was reduced by over 80%, Anthropic reported in its October 22, 2026 article on folding subagents into the main agent loop. The reduction included cuts related to progressively disclosing skills and tools, a technique in which the agent sees short descriptions and loads the full skill or tool only when needed. Anthropic cited the figure while explaining how progressive disclosure prevents context bloat in a single agent.